Getting a status note on screen ahead of a file read takes two additions to a Claude Messages API request and one to the rendering code. The request opts in to a beta and chooses a display value; afterward, the app shows whichever thinking blocks contain text. This Python SDK call to `claude-opus-5-5` makes both request changes, which enable the beta display of progress updates:

```python
client = anthropic.Anthropic()

response = client.beta.messages.create(
    model="claude-opus-5-5",
    max_tokens=16000,
    thinking={"type": "adaptive", "display": "updates"},
    betas=["thinking-display-updates-2026-08-18"],
    tools=[
        {
            "name": "read_file",
            "description": "Read a file in the repository.",
            "input_schema": {
                "type": "object",
                "properties": {"path": {"type": "string"}},
                "required": ["path"],
            },
        }
    ],
    messages=[
        {
            "role": "user",
            "content": "Logins fail after an hour. Find out why.",
        }
    ],
)
```